`claude-sonnet-5-6` is the Claude API model ID for Claude Sonnet 5.6, the default Sonnet model. It answers "sonnet" with no version, "sonnet 5.6", and a request for a "balanced" model. Any phrasing that picks a Sonnet by attribute also resolves to it, including "cheapest sonnet", "newest sonnet" and "latest sonnet".